Who caches the Google access token when you supply it yourself to Claude Models on Google Cloud (Anthropic managed)? In every SDK except Go, you do. A hundred requests mean a hundred calls to your function or token source, so any reuse and any refresh logic must live in your code. In Go, the client holds on to the token until expiry, and what you hand it is an `oauth2.TokenSource`. This option, in any language, is called a token provider.